**We already have backend observability tools. Am I right that LogRocket data from the Claude Code plugin can be used alongside them?**

You are. The marketplace listing for the LogRocket plugin, which connects Claude Code to LogRocket, says that you can combine LogRocket data with your backend observability tools, and it gives the purpose as "comprehensive end-to-end debugging." The LogRocket side of that combination is what the plugin queries in natural language: session replays, metrics, issues and user behavior. The backend side comes from the observability tools that you already use.